Getting from an idea for a Claude Code plugin agent to a finished agent file takes four steps when Claude does the drafting: the author describes what the agent is needed for, sends Claude a generation prompt, receives a JSON configuration back, and turns the JSON into the agent file. This sequence is the usage pattern of the AI-Assisted Agent Generation Template (`agent-creation-prompt.md`) in the plugin-dev plugin's agent-development skill.